# How to register a tunnel CA certificate with curl (deprecated Admin API endpoint)

These steps apply to existing integrations that use the Claude Admin API's Create Tunnel Certificate endpoint for MCP tunnels. The endpoint is in beta and deprecated, and it will be removed after a migration window. New integrations should use `/v1/tunnels` on the Claude API.

1. **Find the tunnel's ID.** It goes in the URL as the `tunnel_id` path parameter and looks like `tnl_01Hx9Kp2RtQvMn3sWbYdLcF8`. The command below reads it from `TUNNEL_ID`.
2. **Prepare the certificate.** The `ca_certificate_pem` field takes a single PEM-encoded X.509 CA certificate of up to 8192 characters, with no private-key material. In the JSON string, the line breaks are written as `\n`.
3. **Set the headers.** `anthropic-beta` must include `mcp-tunnels-2026-05-19`. You may leave out `anthropic-version`, which is optional.
4. **Send the request.** The PEM text shown here is a placeholder, not a real certificate.

```bash
curl https://api.anthropic.com/v1/organizations/tunnels/$TUNNEL_ID/certificates \
    -H 'Content-Type: application/json' \
    -H 'anthropic-version: 2026-10-21' \
    -H 'anthropic-beta: mcp-tunnels-2026-05-19' \
    -H "Authorization: Bearer $ANTHROPIC_API_KEY" \
    -d '{
          "ca_certificate_pem": "---BEGIN CERTIFICATE---\nMIIBexampleEXAMPLEexampleEXAMPLEexampleEXAMPLEexampleEXAMPLEexa\n...illustrative placeholder, not a real certificate...\n---END CERTIFICATE---\n"
        }'
```

5. **Read the result.** A 200 response is a `BetaOrganizationTunnelCertificate` object with seven fields: `id`, `type`, `tunnel_id`, `fingerprint`, `created_at`, `expires_at` and `archived_at`. Its `type` is always `"tunnel_certificate"`. The `id` identifies the new certificate, for example `tcrt_01JmWq4ZxnBvR7tKpY2sLdH9`, and `tunnel_id` names the tunnel that the certificate is registered against.